A non-nil `err` from the Claude API Go SDK does not always mean that the API answered with an error status. The failure may have happened at the transport level, showing up as something like a `*net.OpError` wrapped inside a `*url.Error`. Go code recognizes this case when unwrapping into `*anthropic.Error` does not succeed, so it belongs in the `else` branch of the `errors.As` check.

```go
_, err := client.Messages.New(ctx, params)
if err != nil {
    var apierr *anthropic.Error
    if errors.As(err, &apierr) {
        // non-2xx response from the Claude API
    } else {
        // transport failure, not an API response
    }
}
```